A lawyer who supplies just an independent patent claim and asks to chart only the independents for now gets a chart without dependent-claim rows, along with a notice. The notice names the asserted dependents that were not charted and offers two remedies: pasting in the dependent claim text, or rerunning with `--include-dependents`. Dropping them without comment is not permitted. These are Claude's instructions under Step 4 of the `/claim-chart` skill in Anthropic's litigation-legal plugin.